`design_project_viewed` is a retired activity type in the Compliance API. It recorded that a Claude Design project's content was read, with the reader as the actor. Its `surface` field records which kind of read took place: a project open, a full-content read, a single-file read, a saved-version read, or an export request. Project content reads are no longer recorded, but events of this type may still appear in feeds from `GET /v1/compliance/activities` for reads that occurred while the type was active.